**Q: My team keeps hearing about Claude's computer use, and we're trying to work out where it would pay off for us. What kinds of work is it good for?**

Three kinds of work fit it well: QA testing, automating repetitive workflows, and exploring complex applications. Computer use lets Claude operate a desktop environment directly, taking screenshots, clicking and typing as a person would.

Quality assurance testing is where it is particularly valuable. QA requires someone to interact with a user interface and verify that everything works as expected, and Claude can do both the interacting and the visual checking. Across all three uses, computer use can save substantial time while giving consistent, documented results. Plan to run it in an isolated environment and to verify important results manually.